**I review contracts most days and usually end up stamping them and signing. If I do that through Claude's PDF Viewer plugin, I assume the markup only lives on screen and I can't keep a file of it. Am I right?**

No, you can keep it. The PDF Viewer plugin for Claude lets you download the annotated copy of the PDF once you have finished working on it. Before that step, the plugin supports the tasks you describe: marking up contracts, stamping approvals and placing signatures. It also lets you fill forms with visual feedback.